**Silly question maybe: does the "user profile" live in my customer's Claude account or in mine?** I'm reading about Linked billing and can't tell who owns that record.

**Answer:** It lives in yours. A user profile is a record in your own Claude organization that stands for one of your customers. In Linked billing, a beta on the Claude API, its ID does the routing: a request that should bill the customer carries the profile's ID, and that ID tells Anthropic whom to bill. You can create a profile with the Anthropic Python SDK:

```python
client = anthropic.Anthropic()

profile = client.user_profiles.create(
    name="Example Customer Inc.",
    external_user_details={"reference_id": "cust_2abc3def"},
)

print(profile.id)
```

The response holds an `id` such as `uprof_01HV9Z`. Store it with the customer's record, because every create request makes a new profile.